**Which file am I actually supposed to edit in the Agent Battle Minecraft workshop?**

Edit `my_agent.py`, in the `agent-battle/` directory of Anthropic's `anthropics/cwc-workshops` GitHub repository. It holds the `AGENT = dict(...)` block, which the workshop README calls "your whole interface". Agent Battle is a 45-minute workshop on Claude Managed Agents in which Anthropic's cloud runs the agent you configure and drives a local Minecraft bot. The loop is to write `system` (the system prompt) in that block and run the script again:

```bash
python3 my_agent.py
```

Nothing in `my_agent.py` controls the 5-minute cap or the start position. The bot fixes those, and the leaderboard enforces them.